# Troubleshooting Claude Enterprise spend reports

These entries cover reports built on the cost endpoint of the Usage and Cost Analytics API and on the Spend Limits API, which is available to Claude Enterprise organizations only. Method names are from the Python SDK.

**Some members never show up.** Each API splits its results into pages joined by an opaque cursor, and a report that stops early covers only part of the organization. Give the call an explicit `limit` and follow it to the last page.

**A member's daily series has missing dates.** Consider this query:

```python
cost_rows = client.beta.organization.analytics.cost.list(
    starting_at="2026-06-09T00:00:00Z",
    ending_at="2026-06-23T00:00:00Z",
    time_bucket_width="1d",
    actor_types=["user_actor"],
    group_by=["actor"],
    limit=1000,
)
```

One-day buckets yield rows for days with usage, so a series can be shorter than the date range. Confirm that all pages were read too, since the full series depends on it.

**The latest week looks low, or its total moved between runs.** Cost for recent days is not final, and the last day may be incomplete. For a week-over-week comparison without that day, move both dates 1 day earlier. In the query above, that gives `starting_at="2026-06-08T00:00:00Z"` and `ending_at="2026-06-22T00:00:00Z"`.

**The cap column is empty for a member.** In results from `GET /v1/organizations/spend_limits/effective`, a `null` `amount` indicates unlimited spend. Label it that way and do not convert it to zero.

**The near-cap calculation divides by zero.** That member's `amount` is `"0"`, which allows included usage only. Mark the member as already at the limit and skip the division.